**"Your own retry": the three steps**

Your own retry is the do-it-yourself way to handle a refusal on Claude Platform, written in application code instead of left to server-side or client-side fallback. It has three steps:

1. Detect that the Claude model refused.
2. Send the request to a second model, setting `model` to that model's ID on your platform.
3. Keep the conversation on the second model afterward.

Without a fallback credit token, the second model can be any model. A retry that redeems credit must go to a permitted fallback model of the one requested.